A person who would rather ask questions about their crypto tax data than click through it can connect their account to an AI assistant and make requests in plain language. Reviewing transactions, resolving reconciliation issues and checking tax reports are all handled this way. The Claude marketplace lists the connector that provides this direct account access under the name Summ, after the crypto tax service it connects to.